Claude API server-side fallback (beta), which reruns a request on another model after a safety classifier refusal, fits into a streaming interface. The application can display text as it arrives, indicate where a different model takes over, and identify the model that answered. It opts in by including `fallbacks` in the request along with a beta such as `server-side-fallback-2026-07-01`. Because `max_tokens` limits each attempt separately, the streamed output across attempts can add up to more than that limit.